Hannah writes Python scripts for a translation bureau and deletes her Claude credential from the code by hand before every commit. She wants the scripts to pick it up from somewhere else on her machine.

The `python-dotenv` package handles this locally. She creates a `.env` file in the project directory, adds that file to `.gitignore` so that git never publishes it, and puts the Claude API key inside:

```
ANTHROPIC_API_KEY=your-api-key-here
```

Next she installs the package:

```
pip install python-dotenv
```

Her Python script then loads the key from the environment:

```python
from dotenv import load_dotenv

import os

load_dotenv()
my_api_key = os.getenv("ANTHROPIC_API_KEY")
```

The source file no longer contains the key. If Hannah later deploys to a cloud host, she should prefer the provider's encrypted secret storage to the dotenv file.